**Is there one auto-compact threshold in Claude Code?**

*A teammate and I compared notes and our sessions get summarized at different sizes. What's the real number?*

No single number applies. Where Claude Code runs automatic compaction, which condenses the conversation into a structured summary, is determined by the model you use and by your configuration. The default auto-compact thresholds are set per model, so two people on different models can see different boundaries. Configuration matters as well: `/autocompact` with a token count, like `/autocompact 500k`, changes how full the context window gets first, and Claude Code may assume the wrong window for a custom model ID. Run `/context` to see how much of your window is in use.